Sometimes an operator wants a self-hosted Claude Managed Agents work item (beta) recorded as `stopped` immediately, skipping the wait for the worker's confirmation. A forced stop does that, but it doesn't cut a running tool call short: detection on the worker side still comes with the next heartbeat. Request it by passing `force: true` to `POST /v1/environments/{environment_id}/work/{work_id}/stop`, `force=True` in the Python SDK, or the `--force` flag to `ant beta:environments:work stop`.